New models appear often, and published scores reveal little about how one will perform on a particular scientist's tasks. A personal benchmark answers that question within minutes of running it, and the measurement can be repeated for each release. The scientist also settles ahead of time how to respond once AI improves at those tasks. Claude Academy's beta course AI Fluency for Scientists teaches the method in "Set benchmarks for the progress that matters to you."